**Q: Checking my understanding of the session-report data: the `top_prompts` figures already count tokens used by subagents, so I shouldn't add those on top. Is that so?**

Yes. In Anthropic's session-report skill for Claude Code, `top_prompts` is one of the sections in the JSON produced by the bundled analyzer, `analyze-sessions.mjs`. The skill notes that `top_prompts` already includes subagent tokens. It also rolls task-notification continuations into the originating prompt, so those continuations are counted under the prompt that started the work. Both adjustments are already present in the JSON before Claude embeds it in the HTML report.